Stripe deployed Claude Code to 1,370 engineers using a zero-configuration setup that worked immediately on every developer's machine. Anthropic's article "The path to an AI-native SDLC", published December 17, 2026, cites this deployment under its first prerequisite, which is that a team uses Claude Code on real work every week. The example supports the article's advice to make setup easy when rolling Claude Code out for the first time.